**My collections use CSFLE. I take it `mongodb-qe-size-estimation` isn't meant for them?**

Correct. The `mongodb-qe-size-estimation` skill, part of the MongoDB Atlas (Managed MCP) plugin for Claude, carries an explicit warning not to use it for collections that use Client-Side Field Level Encryption (CSFLE). Its purpose is to estimate the storage and memory impact of encrypting fields in collections that have Queryable Encryption (QE) enabled. Before using it, check which of the two encryption approaches a given collection relies on. A QE-enabled collection fits the skill, and a CSFLE collection is outside it.